**We sync most teams from Entra ID, but I'd like a small project group made by hand in Claude. Do we have to pick one method?**

You don't. Claude Enterprise supports SCIM groups, which are synced from your identity provider, and manually created groups at the same time. Both types can be assigned to custom roles. The difference is where you manage membership. For a SCIM group, you add and remove people in the identity provider, and the change arrives on the next sync. For a manual group, you manage membership in Claude's organization settings. In either case, the custom role's permissions apply only to members whose role is set to "Custom."